Upgrade night at an online tutoring marketplace starts with a shortcut: a script asks the container registry for the image fingerprints and feeds them into the signature check. The check passes, and the developer takes that as proof of the right build.

For MCP tunnels in Claude Enterprise, a passing check proves less than that, because older signed releases also pass it. Anthropic lists each release with its version and digests on the MCP tunnel releases page, and the values should come from there, not from the registry.

The developer copies the chart version and the three digests, each of which starts with `sha256:`, and uses them in place of the placeholders in each command. If the signing identity changes, the same page gives the new value for `--certificate-identity-regexp`. No file is changed until the release passes verification.